To keep information somewhere other than the context window and look it up later, Claude can work with files in a dedicated directory that lives in the developer's own infrastructure. The directory persists from one conversation to the next, and Claude has four operations on its files: create, read, update, and delete. Anthropic announced this file-based system for the Claude Developer Platform on September 29, 2025, presenting it with Claude Sonnet 4.5, under the name memory tool.